# Briefing: Zoom's Official Video SDK Sample Repositories

The Zoom plugin, a partner-built Claude plugin in anthropics/knowledge-work-plugins, includes a Video SDK web guide called Framework Integrations. That guide lists official sample repositories, all under the `zoom` account on GitHub, together with the branch for each one.

| Purpose | Repository | Branch |
|---|---|---|
| Vanilla JS/TS | videosdk-web-sample | master |
| React | videosdk-react | main |
| Next.js (App) | videosdk-nextjs-quickstart | app-router |
| Next.js (Pages) | videosdk-nextjs-quickstart | pages-router |
| Vue/Nuxt | videosdk-vue-nuxt-quickstart | main |
| UI Toolkit (React) | videosdk-zoom-ui-toolkit-react-sample | main |
| Auth Endpoint | videosdk-auth-endpoint-sample | main |

**Seven entries map to six repositories.** Next.js accounts for two rows because videosdk-nextjs-quickstart holds the App Router version on `app-router` and the Pages Router version on `pages-router`.

**Vue and Nuxt share one repository and one branch.** The guide names zoom/videosdk-vue-nuxt-quickstart, on `main`, as the official repository for Vue 3 and Nuxt 3.

**Only one entry uses `master`.** It is videosdk-web-sample, the Vanilla JS/TS sample for plain JavaScript or TypeScript.

**React appears twice.** The entry labeled React is videosdk-react, while the entry labeled UI Toolkit (React) is videosdk-zoom-ui-toolkit-react-sample. Both are listed on `main`.

**One entry is labeled by function.** The guide lists videosdk-auth-endpoint-sample as the Auth Endpoint sample, also on the `main` branch.